A member who signs in to Claude for M365 through the Enterprise Admin Console produces OpenTelemetry spans with `user.email`, `user.bucket`, and `user.account_uuid`, but without `organization.id` or the rest of that group of attributes. A Claude for Government sign-in never includes `org.rate_limit_tier`. Apart from those cases, the group is sent only for a Claude account or Claude for Government sign-in, and the span reference labels its attributes "Claude sign-in only".